**`claude plugin marketplace add`: how URLs are classified**

`claude plugin marketplace add` builds a marketplace source, which tells Claude Code where to fetch `marketplace.json`. It produces a `git` source from a `user@host:path` URL, or from an `http://` or `https://` URL that ends in `.git`, contains `/_git/`, or names a github.com or gitlab.com repository. Appending `#ref` pins a ref. An `http://` or `https://` URL that fits none of the git forms produces a `url` source.

```bash
# git source, pinned to main
claude plugin marketplace add https://git.example.com/team/plugins.git#main
# url source
claude plugin marketplace add https://example.com/marketplace.json
```